**The state field that only the runner writes**

When hill-climbing a Claude-powered app, meaning repeatedly changing it and rescoring it on a fixed eval, one entry in the loop's `_state.json` is off limits for manual edits. It is set by passing the `--approve-harness` flag to the eval runner, which then writes it. That entry is `harness_sha`. The names of the harness files are kept in a separate list, which in the `/claude-api hillclimb` layout is `harness_paths`, with a value like `["eval/run-eval.mjs", "eval/grade.mjs"]`.